Omni Analytics, an AI analytics platform powered by Claude, offers a way to turn prototype dashboards into governed, shareable apps. As its Claude Marketplace listing describes the workflow, a user quickly builds a dashboard in Claude and converts it into a live, interactive Omni app. The resulting app can then be brought back inline with Claude.